**Automatic tool derivation (Anthropic Java SDK)**

Automatic tool derivation builds the definition of a tool, meaning a function that Claude can ask your application to call, from the structure of an arbitrary Java class. Two rules apply. The class name, converted to snake case, becomes the tool name. The class's fields become the tool's parameters. Eligible classes are those declared at top level or as `static` nested classes.

```java
static class GetWeather {
    public String location;
    public String unit;
}
```

This class yields a tool named `get_weather` whose parameters are `location` and `unit`.